A prompt engineer has a pile of design rules for Claude and wonders what should come first. Anthropic's `<frontend_aesthetics>` prompt, from the November 12, 2025 article "Improving frontend design through Skills," puts the problem ahead of the rules. It opens by telling Claude what tends to go wrong:

```
You tend to converge toward generic, "on distribution" outputs.
```

The opening goes on to name the resulting "AI slop" aesthetic and asks for creative, distinctive frontends. Only after that general context does the prompt give targeted advice for each design dimension: typography, color and theme, motion, and backgrounds. Anthropic's authors said they had found that giving the model this type of high-level context is a helpful prompting tactic for calibrating outputs. The engineer can follow the same order by stating the problem and what is being solved for, and then listing advice per dimension.